Omar is a solutions architect about to sketch the design of an internal HR agent. He wonders whether to consult the company's reviewers now or after a first version works.

Anthropic's article "Don't let infrastructure slow down your agent build" (December 14, 2026) recommends asking first. Among its week-one requests is security and compliance requirements: a written list of the information security, privacy and audit requirements for the agent and for each component, obtained before design starts. Anthropic also recommends asking information security, privacy and auditing teams for their requirements before production-grade building begins.

Security, compliance and audit teams usually own these requirements. The process can slow down when they are spread across several teams. Omar therefore contacts each of those teams in the first week and asks for the requirements in writing before he settles on a design.